A token whose subject merely begins with your chosen text won't match a Claude API federation rule unless that text ends in `*`; with no trailing asterisk, the entire subject has to be equal. This rule governs `subject_prefix` in Workload Identity Federation. Whatever form you use, make the prefix specific: it should include your organization or project, together with the branch or environment the workload runs from.